**Why does the C# Bedrock setup for Claude have `?? throw` and no region?**

*Reviewing a teammate's pull request and both details look odd to me.*

Both are normal. `AnthropicBedrockClient`, in the `Anthropic.Bedrock` namespace, is constructed from `AnthropicBedrockCredentialsHelper.FromEnv()`, and `?? throw` handles missing credentials. The default credentials take the region from the `AWS_REGION` environment variable.

```csharp
using Anthropic.Bedrock;
using Anthropic.Models.Messages;

AnthropicBedrockClient client = new(
    await AnthropicBedrockCredentialsHelper.FromEnv()
    ?? throw new InvalidOperationException("AWS credentials not configured.")
);

var response = await client.Messages.Create(new MessageCreateParams
{
    Model = "us.anthropic.claude-opus-4-6-v1",
    MaxTokens = 256,
    Messages = [new() { Role = Role.User, Content = "Hello, world" }],
});
```

This request uses the US regional endpoint on Amazon Bedrock's `bedrock-runtime`, so `AWS_REGION` needs a region that `us.` covers, such as `us-west-2`. Also check that the SDK is pinned to a version before API version `2026-10-21` became the default, because models numbered 4.6 or lower can return a 400 error for it.